A graduate student in marine biology has a messy afternoon ahead. She needs to reread her full field log, fix its misleading title, start a separate note for a new sampling site, and recover a draft that she sent to the trash by mistake. All of it is in Evernote.

The Evernote MCP server, which links an Evernote account to AI tools and is listed in the Claude marketplace, handles each step on real notes. It can fetch a note's full content, tags and attachments, so the whole field log is available. It can update titles and bodies, which fixes the bad title. It creates new notes in the right notebook, so the sampling site is filed where it belongs. It can also restore anything that ends up in the trash. The plugin's tool list includes `get_note`, `edit_note`, `create_note` and `restore_note`.